**What values can `scope.type` and `source.type` take in the effective spend limits response? Building an enum.**

Both fields share the same seven scope types in the Claude API's List Effective Spend Limits response (`GET /v1/organizations/spend_limits/effective`):

- `user`, with `user_id`, selects a single member.
- `seat_tier` carries a `seat_tier` string.
- `rbac_group` carries `rbac_group_id`.
- `organization_service` carries a `service` string.
- `organization` has only its `type`.
- `workspace`, with `workspace_id`, selects one workspace of a Claude Console organization.
- `usage_tier` has only its `type`.

One enum can cover both `scope` and `source`. The `workspace` and `usage_tier` types are part of the schema and describe Claude Console organizations, but this endpoint itself is supported only for Claude Enterprise organizations.